**Q: My plan is to let a chat grow until it no longer fits Claude's context window, then ask for a summary to rescue it. Does that work?**

No, by then it is too late. With on-demand compaction on the Claude API (beta header `compact-2026-09-04`), you send the conversation as it stands along with `compaction: {"type": "summarize"}`. That conversation must still fit the model's context window, so your application has to compact before it outgrows the window.

Choose a limit below the context window and compare the conversation's size with it after each turn. Adding `input_tokens` and `output_tokens` from the last response's `usage` estimates the next request. With prompt caching, add `cache_read_input_tokens` and `cache_creation_input_tokens` too. The token counting endpoint is another way to measure the same messages.